An administrator named Henrik reviews logged responses from the machines that host his firm's agent sandboxes. He wants a simple yes or no on whether a particular check-in prolonged the worker's hold on its job. The Claude API answers that in the response of the Record Heartbeat endpoint, `POST /v1/environments/{environment_id}/work/{work_id}/heartbeat`, which records a heartbeat for a work item in a self-hosted sandbox environment.

The field to read is `lease_extended`. It is a boolean that tells whether the heartbeat succeeded in extending the lease on the work item, so `true` means the extension happened and `false` means it did not. The same `BetaSelfHostedWorkHeartbeatResponse` object also carries `state` and `ttl_seconds`, the effective TTL applied to the lease. Henrik does not need to issue heartbeats himself, as the pre-built environment worker in the SDKs and CLI calls this endpoint automatically.